**Activities with no organization in the compliance feed**

Login and logout events, and calls to the Compliance API itself, are examples of activities that may not be tied to any organization. In records from Claude's `GET /v1/compliance/activities` endpoint, an activity without such a tie has a null `organization_uuid`, the field that otherwise identifies where the activity occurred. Records like `account_deleted` and `abuse_decision_received` carry that field alongside `organization_id`, a date-time `created_at`, the `actor`, the activity `type`, and a unique `id` of the form `activity_abcd1234`. Code that groups activities by organization needs to handle the null `organization_uuid` case.